"Make it better" is the whole brief that a developer received for a Claude-powered hotel booking assistant. It has a test suite, but better could mean several things.

Running `/claude-api hillclimb` leads to a loop of changing the app and rerunning a fixed eval, and the goal is settled first because the loop behaves differently for each one. The options are:

- Raise the headline metric, the eval's main quality score.
- Cut cost per request, holding the headline metric within noise of baseline.
- Cut latency, with the same hold on the headline metric.
- Move to another model and recover the headline metric on it.

Raising the headline metric is the recommended goal when the eval is new and the score has obvious room. If the booking assistant's suite was just built and many cases fail, that option fits.